Y2K, Brutalism, Memphis and Swiss International are design movements that Claude is pointed to for frontend inspiration, alongside four cultural aesthetics: Cyberpunk, Solarpunk, Vaporwave and Dark Academia. These eight references supplement a separate group of IDE/terminal themes. They are listed under the `<use_interesting_themes>` tag of `prompts/FRONTEND_AESTHETICS_GUIDE.md`, the frontend prompt guide in Anthropic's archived AWS re:Invent 2025 demo repository, `anthropics/riv2025-long-horizon-coding-agent-demo`.